An account with Hugging Face and an `HF_TOKEN` for authentication are needed before one Claude marketplace plugin can be used. The plugin in question trains and fine-tunes language models on cloud GPU infrastructure, manages datasets, and runs Hugging Face Hub operations through the `hf` command-line interface. Its listing, under the name Hugging Face Skills, gives the account and token as a requirement.